**An unfamiliar Plugin is not necessarily a stray one**

A cleanup script in a Claude Enterprise organization may come across a Plugin that its own pipeline never created. That alone is no reason to remove it, since administrators and members can add Plugins in claude.ai. The caution matters because the Plugins API's permanent deletion call covers organization-owned Plugins, member-owned Plugins, and even those of people who have since left the organization. The call in question is the Claude API's Delete Plugin endpoint, `DELETE /v1/organizations/plugins/{plugin_id}`.